A training coordinator at a consultancy wants to separate skills that staff build for themselves from those that belong to the whole company. She has been guessing from skill names, which fails whenever someone calls a private experiment "Company Template".

The Compliance API activity feed, `GET /v1/compliance/activities`, states it directly. Three activities, `claude_skill_created`, `claude_skill_deleted` and `claude_skill_replaced`, have a `scope` field that says whether the skill is the member's own or the organization's. Its values are `"personal"`, `"organization"` and `"unspecified"`. The same three activities also have an `owner_user_id` string.

Both fields are optional and nullable, so her report needs a third bucket for records where `scope` is absent, `null` or `"unspecified"`. Skills that work as plugins are logged under `claude_plugin_created`, `claude_plugin_deleted` and `claude_plugin_version_created` instead, so they won't appear among these three types.